**Moving a browser agent from the Claude API to Amazon Bedrock**

*My browser agent runs on Claude Opus 5.6 through the Claude API. I figured Amazon Bedrock supports the same models for this tool. Can I just move it?*

Not with that model on the platform listed as Amazon Bedrock. There, the browser use tool (`browser_toolset_20260801`) is available through the Messages API on ten models: Claude Fable 5.1, Mythos 5.1, Fable 5, Mythos 5, Opus 5.5, Opus 5, Opus 4.8, Sonnet 5.5, Sonnet 5, and Haiku 5.5. Four models supported on the Claude API are missing: Claude Fable 5.2, Mythos 5.2, Opus 5.6, and Sonnet 5.6. Amazon Bedrock (bedrock-runtime) is listed separately with a different set of models, and that set does include Claude Opus 5.6.